**Q: I'm used to treating the version header as mandatory on Anthropic requests. Do I have to send it when I retrieve an RBAC role, and what value would I use?**

For the Claude API's Get RBAC Role endpoint (`GET /v1/organizations/rbac_roles/{rbac_role_id}`), the `anthropic-version` header is optional. It takes a string value. A sample request to this endpoint includes it with the value `2026-10-21`:

```bash
curl https://api.anthropic.com/v1/organizations/rbac_roles/$RBAC_ROLE_ID \
    -H 'anthropic-version: 2026-10-21' \
    -H "Authorization: Bearer $ANTHROPIC_API_KEY"
```

If you choose to send the header, `anthropic-version: 2026-10-21` matches that sample. The endpoint fetches one RBAC Role by ID and, like the rest of the RBAC Roles API, is limited to Claude Enterprise organizations.